**Surely the Anthropic CLI handles only a handful of common calls, and I'll need an SDK for the rest of the API resources?**

Its coverage is wider than that. The Anthropic CLI, which you invoke as `ant`, exposes every API resource as a subcommand, so no resource is reachable only through an SDK.

Two commands show the range. `ant beta:sessions connect` is an interactive session viewer that prompts you to allow or deny tool calls. `ant apply` is the recommended way to keep agents, environments, skills, memory stores, vaults and deployments as version-controlled files.